**Q: I figured the Cookbook's orchestrator-workers example uses a big model for planning and a smaller one for the workers. Which two models are they?**

It uses just one. The Claude Cookbook orchestrator-workers recipe (December 19, 2024) sets a single constant in Python and describes it as a fast, capable model for both roles:

```python
MODEL = "claude-sonnet-5-5"  # Fast, capable model for both orchestrator and workers
```

The orchestrator, which plans the subtasks, and the workers, which carry them out, all run on `claude-sonnet-5-5`. The recipe's `FlexibleOrchestrator` class takes `model: str = MODEL` in its constructor, stores it as `self.model`, and passes that same value to the planning call and to each worker call.